Reloading a skill's instructions and permissions is why a free-form message is the wrong way to restart after Ctrl-C, a usage limit, an error or a closed terminal. The right way is to return to the same directory and repeat the original command line, after which work carries on from the run folder under the original settings. This procedure applies to the `/math-proof:solo` and `/math-proof:siege` lines of Anthropic's math-proof plugin for Claude Code.